**Coming from a setup where the vendor hosted everything. In Claude Managed Agents, if I add my own inventory-lookup tool, does Anthropic execute it for me?**

It does not. A tool like that is a custom tool, the type that your application runs rather than Anthropic. The exchange happens through events:

1. The agent signals the call by emitting an `agent.custom_tool_use` event.
2. Your application reads the event's `evaluated_permission`.
3. If the call is allowed, your application runs the inventory lookup and sends the result back in a `user.custom_tool_result` event.

Run the tool only when the call is allowed. MCP tools (`mcp_toolset`) differ in that Anthropic's orchestration layer runs them, and in a `cloud` environment Anthropic also runs the prebuilt tools of `agent_toolset_20260401`.